The developer of a chess club's pairing assistant assumed that the Claude API would remember which button `ref_7` meant. It doesn't: the browser use tool (`browser_toolset_20260801`) runs entirely against the application's own browser automation.

The executor, meaning the application code that carries out Claude's calls, issues element references in `read_page` and `find` output. It records what each one points to, whether an accessibility-node ID, a stored selector, or an equivalent, and acts on that node when the reference returns. A minimal Python store reuses existing numbers:

```python
refs = {}  # per tab: {node_id: "ref_N"}

def ref_for(tab, node_id):
    issued = refs.setdefault(tab, {})
    if node_id not in issued:
        issued[node_id] = f"ref_{len(issued) + 1}"
    return issued[node_id]

def on_navigate(tab):
    refs.pop(tab, None)
```

Numbers already handed out must not change until the tab navigates. Renumbering earlier silently invalidates references that Claude is still holding.